**I need a fixed `ui.domain` for my MCP App, so I'll just grab the conversation ID from `hostContext` and put it in the channel name. Which field holds it?**

None does. Claude provides no conversation ID in `hostContext` or in the tool-call arguments. To combine a fixed `_meta.ui.domain` with per-conversation supersession elections, where only the newest widget copy stays active, generate your own scope key on the server. A UUID minted once per client connection is one option. Return it in the tool result's `structuredContent`, and have the widget append it to the `BroadcastChannel` name. In this TypeScript, `scopeKey` is a name of your choosing:

```ts
// Server: in the tool result
structuredContent: { items: list, seq, createdAt, scopeKey },

// Widget: after reading scopeKey from the toolresult event
const channel = new BroadcastChannel(`my-app-cart-supersede-${scopeKey}`);
```